**Managing DataCamp teams and members from an AI assistant**

Setting up or removing a team maps to `create_team` and `delete_team`, while `add_team_member` is named for adding a person to one. Invitations are represented by `create_invite_link`, and waitlist decisions by the pair `approve_waitlist_entry` and `deny_waitlist_entry`. For retrieving a group there is `get_group`. These seven team and membership tools belong to the DataCamp plugin in the Claude marketplace, where team admin requires authentication.